# Worked example: one `pdf` skill, three names in Claude Code

An MCP skill is a skill that an MCP server provides to Claude Code alongside its tools. MCP skills need Claude Code v2.1.331 or later, and those from claude.ai connectors need v2.1.347 or later. Each one is named `<server>:<skill>`, and the server part depends on how the server was connected. This example follows a `pdf` skill through three setups.

**Setup 1: a server you added.** Priya added a server named `docs`. Its skill is called `docs:pdf`, and she runs it on a file by typing the name as a command:

```text
/docs:pdf report.pdf
```

**Setup 2: a claude.ai connector.** Marco uses a connector named Docs. Connector servers add a prefix, so in his terminal the skill appears as `claude_ai_Docs:pdf`.

**Setup 3: a plugin's server.** Lena gets a `docs` server from a plugin called `my-plugin`. Plugin servers add a prefix too, and her skill is `plugin_my-plugin_docs:pdf`.

One more rule shapes the `<server>` part: spaces and punctuation turn into `_`, and `-` is the exception. That is why the hyphen in `my-plugin` survives in Lena's skill name.

## Looking the name up

None of the three has to build the name by hand. Typing `/` at the prompt finds skills in the terminal, in VS Code, and in the Code tab of the Desktop app. Marco, working in the terminal, can also run `/skills`, which is available there and in VS Code. Typing the command is only one of two ways to use an MCP skill, and the other is to ask Claude to use it.